**What the tool name means in a `canUseTool` callback**

The tool name passed to the Claude Agent SDK's `canUseTool` callback (`can_use_tool` in Python), the function that receives Claude's requests for user input, identifies what kind of request has arrived. A name such as `"Bash"` or `"Write"` signals a tool call that the permission flow, the series of checks deciding whether a call may run, has neither approved nor denied yet. The name `"AskUserQuestion"` signals something different: Claude has a question for the user.